Financing rounds, dissolution or winding down, change-of-control provisions, equity issuances to new investors, material real estate transactions, M&A transactions (mergers, investments, asset purchases, stock purchases) and anything that later due diligence will scrutinize share a label: major one-off actions. For a board consent covering any of them, review by outside counsel is prudent whatever draft the tool turns out. That advice comes from the scope warning of the written-consent skill, in the corporate-legal plugin of Anthropic's anthropics/claude-for-legal repository.